What a legal team wants from its AI vendors and what it agreed to in their terms can differ. In Anthropic's ai-governance-legal plugin, found in anthropics/claude-for-legal, the first of these is recorded by the cold-start interview that configures the team's profile. Examining the second, and flagging wherever the agreed terms depart from the desired positions, is the stated purpose of the skill called vendor-ai-review.